The `auth` block in the Zoom plugin's Scribe batch submit example holds AWS credentials inside a nested `aws` object. It has three fields: `access_key_id`, `secret_access_key` and `session_token`. The block appears twice in the Zoom Scribe job request, once in the `input` object and once in the `output` object, so each of the two carries its own credentials. The example shows every value as an ellipsis.

```json
"auth": {
  "aws": {
    "access_key_id": "...",
    "secret_access_key": "...",
    "session_token": "..."
  }
}
```